**`Remote Control is only available when using Claude via api.anthropic.com`**

This Claude Code authentication error states a requirement of Remote Control, the feature that makes a session running on one computer available on your other devices. Remote Control works only when Claude Code uses Claude via `api.anthropic.com`. If Claude is reached in any other way, Remote Control is not available and Claude Code displays this message.